A legal research startup runs an assistant that works through long case files over many steps, reads scanned exhibits, and has to keep track of earlier findings. The team spent weeks tuning its prompts on Claude Opus 4.7 and worries that a model change means rewriting all of them.

Claude Opus 4.8 matches this workload. Its particular strengths are long-horizon agentic work (tasks that the model carries through many steps), knowledge work, vision, and memory tasks. The multi-step research, the scanned exhibits and the recall of earlier findings each fall into one of those areas.

A full rewrite isn't the starting point either, because Claude Opus 4.8 performs well on existing Claude Opus 4.7 prompts without changes. The team can run its current prompts as they are, then tune only the behaviors that need it, such as response length, effort level or tool use.